A property management company runs long-lived agents that sort maintenance requests from tenants. Weeks in, the finance lead asks for a spending limit on the ones already running. The developer had launched them with no limit at all.

In Claude Managed Agents (beta), the spending cap is a session's `budget`, and it can be attached only when the session is created. A session that began with a budget can have it changed or removed later. One that began without a budget can never gain one, so the existing sessions can't be capped, and capped work needs new sessions.

If a limit might be wanted later, the developer can include a generous one from the start and adjust it. This Python SDK call sets $50, written in cents:

```python
session = client.beta.sessions.create(
    agent=agent.id,
    environment_id=environment.id,
    budget={
        "type": "limit",
        "max_list_cost": {"amount": "5000", "currency": "USD"},
    },
)
```